Two values tie a self-hosted Claude Managed Agents (beta) worker to its work: which environment's queue it serves, and the key that authenticates it to that queue. With the `ant` CLI, you can export both on the worker host:

```bash
export ANTHROPIC_ENVIRONMENT_ID="<your environment ID>"
export ANTHROPIC_ENVIRONMENT_KEY="<your environment key>"
ant beta:worker poll
```

The same values can go on the command line, where the environment is given by `--environment-id` and the key by `--environment-key`.